**Q: Checking my understanding of the Zoom plugin's WPF sample: the join only happens if SDK initialization succeeds first, correct?**

Correct. In the WPF example from the Zoom plugin's SDK wrappers guide, `_sdk` is the `ZoomSDKManager` C++/CLI wrapper around the native Zoom SDK. The join button handler first calls `Initialize` with the path `.\sdk\x64\bin` and keeps the boolean result. `JoinSession` runs only when that result is true. Its three arguments come from text boxes in the window: the session name, the user name, and the token, which is read from a JWT token text box.

```csharp
private void JoinButton_Click(object sender, RoutedEventArgs e)
{
    bool initialized = _sdk.Initialize(@".\sdk\x64\bin");
    if (initialized)
    {
        _sdk.JoinSession(
            sessionName: SessionNameTextBox.Text,
            token: JwtTokenTextBox.Text,
            userName: UserNameTextBox.Text
        );
    }
}
```